**Q: Would dropping from Claude Sonnet 4.6 to Claude Haiku 5.5 shrink how much I can send and get back? I always thought Haiku was the small-window model.**

The stated limits are identical. Claude Sonnet 4.6 and Claude Haiku 5.5 both have a 1M-token context window and a 128K-token maximum output. The small window you remember matches Claude Haiku 4.5, which has 200K of context and 64K of output.

Those limits are measured in tokens, though, and Claude Haiku 5.5 uses a newer tokenizer (the component that splits text into tokens) that counts the same text as about 30% more tokens. If your inputs sit near the 1M window, or your responses approach 128K, recount them for Claude Haiku 5.5 rather than trusting figures from an older tokenizer.